**Telling read-only calls apart in a mod hook**

Suppose a Claude Code mod should allow GitHub calls that are read-only and bring every other call to a person. The hook that makes this choice handles the mod's `tool.check` event, and it needs a way to recognize the read-only calls. That event carries a field for the purpose, set whenever the tool reports its call as read-only:

```
e.isReadOnly
```

Calls with `e.isReadOnly` set can be passed through, and the hook asks about those without it.